The structured JSON version of the 30-day content brief, produced by the content-strategy skill in Anthropic's Small Business plugin, travels alongside the visual artifact, which is the HTML page that shows the brief to the owner. The skill says the JSON "rides along unchanged." It defines the JSON as an input to other skills and states that it is not a second deliverable.